**Q: It's just a test setup of self-hosted Claude Managed Agents on Docker Compose. Surely I can flip the plain-text credentials option and skip the encryption key?**

Not on Docker Compose. `store.allow_unencrypted_credentials: true` lets a PostgreSQL-backed server start without `store.credentials_encryption_key` and store credentials in plain text, but four cases still need a key:

- You use Docker Compose.
- The database has ever had a key.
- You set `git.allowed_hostnames`.
- You store OAuth credentials without a secret manager.

The Docker Compose install sets the key for you, as the Kubernetes install does. If you later move to Kubernetes, the Secret that holds your server's keys must include a `CMA_STORE__CREDENTIALS_ENCRYPTION_KEY` entry, even an empty one.